**The `apify--` tools**

The `apify--` prefix, written with two hyphens, begins the names of four tools in the Apify plugin for Claude. They are:

- `apify--rag-web-browser`
- `apify--screenshot-url`
- `apify--web-fetch`
- `apify--website-content-crawler`

No other tool in the plugin's Claude marketplace listing starts this way; names such as `search-actors` and `get-dataset` carry no prefix. Apify is described in that listing as a marketplace of tools for web scraping, crawling, data extraction and web automation.